**Stopping the Claude Code GitHub Action from running**

To make the Claude Code GitHub Action stop running in a repository, open `.github/workflows/` and delete each workflow that references `anthropics/claude-code-action`. In a repository configured with quick setup (running `/install-github-app` from Claude Code), one of those files is named `claude.yml`. If the pull request review workflow was chosen during that setup, there is a second file to remove, `claude-code-review.yml`.